**Q: I just started a TurboOffice trial and honestly can't tell what it'll cost or what I still have to set up. Can the Claude plugin help with that, or is it only for deals?**

It can help. The Turbooffice plugin for Claude has an `account` skill that is about your own TurboOffice account, not about any deal. It covers your plan, the trial and what it costs, who pays for it, and what is limited. The skill also covers setup that remains open, which can include association forms such as GAR, a license, or the AI assistant.